Two bodies of code need to be kept apart when working with riv2025-long-horizon-coding-agent-demo, the archived Anthropic repository built for AWS re:Invent 2025. The code found on the `agent-runtime` branch was written by the agent and makes up Canopy, which the onboarding guide calls the "generated app". The codebase that runs the agent, the repository itself, goes by a different name in that guide: the "harness".